Before drafting an initiating coverage report, Claude needs to know which company the report covers. In the equity-research plugin of Anthropic's GitHub repository anthropics/financial-services, that information can arrive in two ways. When the user passes a company ticker, Claude is told to use it; when no ticker is given, Claude is told to ask the user which company to initiate on. This rule, along with the argument hint "[company ticker]", is written into the plugin's `initiate` command.